`permissions.defaultMode` sets the starting permission mode for new local sessions in the Claude desktop app's Code tab, because the app reads the same settings files as the Claude Code CLI. A mode picked in the mode selector during a local session is remembered per folder and outranks a `defaultMode` in the project's `.claude/` settings. Plan is the exception and applies to that session only. A new local session can still start in a `defaultMode` from `~/.claude/settings.json` or managed settings, so check the mode before sending your first message.